Using Claude Models on Google Cloud (Anthropic managed) from Java calls for its own add-on to the Anthropic Java SDK, and `anthropic-java-vertex` is not it. The right one is in beta and sits beside `anthropic-java` in the build with a matching version number. Its name is `anthropic-java-google-cloud`. If the code refers to `GoogleCredentials` and the import is unclear, the package to use is `com.google.auth.oauth2`:

```java
import com.google.auth.oauth2.GoogleCredentials;
```